**Q: If a memory moves to a different path, it gets a new ID, doesn't it? I've been planning to look IDs up again after every move.**

It does not. In the Anthropic Terraform provider's `anthropic_beta_bedrock_memories` data source, each memory has a unique `id` of the form `mem_...`, and that ID stays the same when the memory's path changes. A memory that moves away from `/notes/todo.md` keeps the `mem_...` value it had, so a change of path gives you no reason to look the ID up again. The `id` is also the value to pass when you retrieve, update or delete the memory. It is a separate field from `memory_store_id` (`memstore_...`), which identifies the store.